**I have the same remote MCP server set up twice: once added directly in Claude Code and once as a connector on claude.ai. Which one does Claude Code use?**

The one you added in Claude Code wins. When a server configured in Claude Code and a claude.ai connector (an MCP server added in claude.ai) point at the same URL, the Claude Code entry takes precedence.

You can see this by running `/mcp`, which lists the connector as hidden. If you'd rather go through the connector, the same panel shows how to remove the duplicate entry so that the connector is used instead.